Changing an existing agent with Anthropic's TypeScript SDK is a POST to /v1/agents/{agent_id}, the same path that a GET uses to fetch the agent. A new agent comes from a POST to /v1/agents, and a GET on that path lists agents. All four operations are in beta, as `update`, `retrieve`, `create` and `list` on `client.beta.agents`.

```ts
client.beta.agents.update(agentID, { ...params })   // BetaManagedAgentsAgent
client.beta.agents.retrieve(agentID, { ...params }) // BetaManagedAgentsAgent
client.beta.agents.create({ ...params })            // BetaManagedAgentsAgent
client.beta.agents.list({ ...params })              // BetaManagedAgentsAgentsPageCursor
```